Meera runs operations for a small design studio in Pune and wonders whether the AI assistant her team already uses could help with an online purchase from start to finish, beyond simply suggesting what to buy.

The Claude marketplace has a listing that addresses this, called Shop by Razorpay. Its stated purpose, in Razorpay's words, is to "Enable Agentic Commerce across Diverse Set of Merchants in India from Product Discovery to Payments." Agentic commerce here means that the assistant works through tools to handle the steps of a purchase. The scope runs from finding a product at one end to paying for it at the other, and it is aimed at merchants in India.

To use it, Meera opens the Shop by Razorpay page on the Claude marketplace and follows the "Add to Claude" link, which opens in a new tab.